**Memo to a new teammate: our curl conventions for Managed Agents**

Welcome. We talk to Claude Managed Agents, which is in beta, with plain curl and no SDK. Four conventions will get you started.

Define the common headers once:

```bash
HEADERS=(
  -H "Content-Type: application/json"
  -H "x-api-key: $ANTHROPIC_API_KEY"
  -H "anthropic-version: 2026-10-21"
  -H "anthropic-beta: managed-agents-2026-04-01"
)
```

To put a session to work, post a `user.message` event:

```bash
curl -X POST https://api.anthropic.com/v1/sessions/$SESSION_ID/events "${HEADERS[@]}" \
  -d '{"events": [{"type": "user.message", "content": [{"type": "text", "text": "Review the auth module for security issues"}]}]}'
```

You will reuse that URL and that `events` wrapper often. Returning a custom tool's output (`user.custom_tool_result`) and answering a paused tool call (`user.tool_confirmation`) are POSTs to the same endpoint, told apart by `type`.

To see what a session has done, drop the POST and the body. Results come in pages, so the first response may not be the whole story; add `page` to fetch the next one:

```bash
curl https://api.anthropic.com/v1/sessions/$SESSION_ID/events "${HEADERS[@]}"
curl "https://api.anthropic.com/v1/sessions/$SESSION_ID/events?page=page_abc123" "${HEADERS[@]}"
```

The last convention concerns approvals. A tool-use event showing `"evaluated_permission": "ask"` is paused until we reply with a `user.tool_confirmation` whose `result` is `allow` or `deny`. When you are at your desk following a run, the decision can be yours, or it can come from a rule we have written. For runs that nobody is watching, the reply is `deny`. We never ship a loop that answers `allow` to every paused call.